**Keeping a hook's tool-call check alive in Claude Code**

Turning off local MCP servers in the Enterprise Admin Console can disable a check: if a Claude Code hook inspects tool calls by way of a local server, nothing is inspected while that server isn't running. Matching calls then go ahead unprompted wherever the permission rules or mode permit, and Auto mode is the default start for interactive terminal sessions unless **Allow Auto mode** is off. A hook with `onFailure` set to `block` behaves differently, and all calls it matches are refused. To avoid both outcomes with **Allow local MCP servers** off, list the server's command under `allowedMcpServers` on the **Claude Code** page.